A maker of trivia-night question generators runs two Terraform configurations, one whose provider block uses the Claude API and one whose block uses Claude Platform on AWS. Each needs a workspace with the company's own encryption key, and the engineer would like to paste identical steps into both.

The steps differ. With the Anthropic Terraform provider, the provider block's platform decides the procedure, and the place where the key lives doesn't.

* **Claude API:** apply the `anthropic_external_key` resource on its own, validate the key, and only then set `external_key_id` on the `anthropic_workspace`.
* **Claude Platform on AWS:** declare the `anthropic_external_key` resource and set `external_key_id` on an `anthropic_workspace`. The key gets checked when it is attached.

In both cases, grant Anthropic access to the key beforehand. An attached key can't be detached or replaced.